A house painter discovers a furious review describing a job he never did, on a street where he has never worked. His first impulse is to take it apart line by line.

For an unfair or false review, the review-reputation skill in Anthropic's Small Business plugin prescribes three moves: stay calm, correct the one factual point, and stop. The skill explains that the audience is not the reviewer. It is the next customer reading the exchange, who is watching how the business behaves under provocation. The skill's example:

> We don't have a record of a service call at this address, so this may be a mix-up with another company. If we did work for you, call me at 555-0142 and I'll sort it out. — Ray

The painter's reply would likewise make a single correction, that he has no record of the job, without a longer rebuttal.